The optional chart list in Task 4 of the initiating-coverage skill (equity-research plugin, Anthropic's financial-services repository) has ten entries: chart_19 Customer Acquisition Trends, chart_20 Unit Economics Evolution, chart_21 Product Roadmap Timeline, chart_22 Geographic Expansion Map, chart_23 R&D Investment Trends, chart_24 Sales & Marketing Efficiency, chart_25 Working Capital Trends, chart_26 Debt Maturity Schedule, chart_27 Ownership Structure and chart_35 Analyst Price Target Distribution.